**Q: Program status changed on a user profile. What's the event called, and what's in it?**

The event type is `user_profile.program_status_updated`, part of the Claude API's beta webhooks. It arrives in the `data` field of a `BetaWebhookEvent`, as a `BetaWebhookUserProfileProgramStatusUpdatedEventData` object.

Apart from `type`, that object has three fields: `user_profile_id`, `organization_id` and `id`. The `user_profile_id` value is the ID of the user profile that triggered the event, and it is the field to rely on, because the `id` inside `data` is deprecated. The data has no field for the new status value, and it has no `workspace_id`, so a handler should not expect either one on this event.